**Easily confused capabilities in Claude Enterprise custom roles**

When editing a custom role on a Claude Enterprise plan, an administrator meets capabilities whose names suggest more or less than they cover. The entries below mark the boundaries. They apply to members whose role is set to "Custom."

**Artifacts.** This switch controls authorship: creating and publishing artifacts from Claude Code and Cowork, and sharing them within the organization. Turning it off doesn't hide shared work. The member may still open artifacts shared with them, leave comments, and change the data up to Contributor access, though creating, editing, publishing, and sharing are blocked.

**Claude Design [standalone].** The standalone version of Claude Design closed on December 14, 2026, and this capability lets members move or download their projects from it. Claude Design in conversations and the Artifacts tab answers to a different capability, Design, found under Artifacts.

**Claude Meetings (beta) and Meetings with external guests.** The first lets members add Claude to their meetings, where it can take notes, create artifacts, and delegate tasks. The second is a separate switch for adding Claude to meetings that include external guests.

**CAPTCHAs and other human checks.** With this capability, members can let Claude attempt a CAPTCHA or a similar test that the user is human. It isn't limited to the Claude in Chrome browser extension, since it applies to the built-in browser too. Claude requests the user's permission first.